**Deciding to deploy from the terminal output**

Deploying a Claude Enterprise MCP tunnel release, or copying it into a private registry, waits on a simple count. Zero, one, or two successes from the cosign check rule the deployment out. A full result clears it, and the deployment then uses exactly the digests that passed. The thing being counted is the `Verified` line, and three of them are required.